A newly hired counsel, Wei, joins a company with staff in California and the UK. He wants his legal assistant plugins to have a record of where the business operates and which agencies oversee it, and he is tempted to paste in every agency he can think of.

The shared Company Profile template for Claude for Legal plugins has a part for this, titled "Geographic and regulatory footprint", with four fields. "Jurisdictions we operate in" takes a list, in a style such as US (CA, NY, TX), UK, EU (DE, FR), AU, SG. "Primary jurisdiction" is where the bulk of work happens. "Regulators we're subject to" gives SEC, FTC, ICO, EDPB, ASIC and OAIC as examples and says to list "only what applies", so Wei should leave the others out. "Open regulatory matters" records current matters, or none.